Compartment IDs are the values listed to restrict an AWS KMS key to particular Claude workspaces under customer-managed encryption keys (CMEK). The restriction is optional. The standard key policy conditions Anthropic's `kms:Encrypt` and `kms:Decrypt` access on the Anthropic organization ID, and an organization that wants a narrower scope can also name specific workspaces through their compartment IDs.